**What a successful `wag` create response does and doesn't show**

A `wag` credential is the vault entry for a workload authorization grant, the beta Claude Managed Agents feature that gives an agent its own identity on an MCP server. The create call stores the credential and returns an issuer URL, but it never contacts the MCP server. The validation endpoint for OAuth credentials offers no help either, since it doesn't support this type. The way to test the setup is to run a session.